A developer at a design agency is defining a data structure for the response that arrives when her service on Claude Platform on AWS asks for a customer's Verification Portal link. She wants every field accounted for before she writes the parser.

The response from Create Enrollment URL (`POST /v1/user_profiles/{user_profile_id}/enrollment_url`, beta User Profiles API) is a `BetaUserProfileEnrollmentURL` object with three fields:

- `type` is the object type, and its value is always `"enrollment_url"`.
- `url` is a string with the enrollment URL to send to the end user.
- `expires_at` is a string giving the moment when the URL expires, as an RFC 3339 date-time.

She can model `type` as a constant, forward `url` to the customer, and store `expires_at` beside it, since the URL is valid until that time. Services on the Claude API create an action URL instead.